**I merged our Claude Approvals policy and the check shows up on pull requests, but it doesn't seem to enforce anything. Did I break it?**

Probably not. Look for `mode: observe` near the top of `.claude/approvals.yml`:

```yaml
version: 1
mode: observe
```

While that line is there, the **Claude Approvals** check only reports what your rules would decide, without enforcing them. The starter policy includes it, so anyone who copied that policy begins in this state.

To make the rules take hold, delete the `mode: observe` line. Claude Approvals reads policy files from the default branch, so the deletion counts once it has been merged there.